**Capping a single wait in an async tool loop**

To tell Claude how long any one wait for a slow tool's result may go on, a developer picks a whole number of seconds no lower than `1` and no higher than `86400`. That integer goes in `max_wait_seconds` on the wait tool's entry in a Claude API request, and the field can be omitted. Claude learns the number from the API, while enforcing it falls to the application's own tool loop. A five-minute cap looks like this:

```json
{ "type": "wait_20261101", "name": "wait", "max_wait_seconds": 300 }
```